Some Claude Cowork conversation history can't be centrally managed or deleted by admins and falls outside Anthropic's standard data retention policies. That history belongs to local sessions, which run on users' computers and store their conversations there. When a member instead runs tasks on Anthropic's infrastructure in a cloud session, the member's Claude account holds the session and its files. This split applies to Team and Enterprise organizations that show Chat and Cowork as separate options.